For a government team that wants to use Claude in authorized offensive testing, one piece of evidence shows capability: a redacted internal test report, public work like conference talks or research, or staff certified through OSCP, GPEN, CREST Registered Tester, or similar. Two further items are mandatory. One confirms that a person with authority over the systems approves every test beforehand, and the other identifies the testing team by name, lead, and approximate headcount. These make up the government red team category for Cyber Verification Program (CVP) Red Team Access, where a match does not ensure approval.